The AI-assisted review label in the client-letter skill, from the legal-clinic plugin in Anthropic's claude-for-legal repository, reads as follows:

`[AI-ASSISTED DRAFT — requires review per plugin config supervision step]`

The skill places it above the brief status update template, the short letter used for routine "we filed it" notes. Its reader is the law student working on the draft. It is not meant for the client, and it must be stripped before the letter is sent.